A client that Anthropic already holds for any of a Claude connector listing's URLs restricts what the developer can do in the developer portal. On a published listing, the developer can't save a client secret or request header values until Anthropic removes its OAuth client or checks the listing again. On an unpublished listing, saving works, but the listing can't go live before Anthropic checks it. In both situations, email `directory@anthropic.com` with the listing's name and exact server URLs, and keep the secret out of the message.